Fuzzy matching for commands is listed twice in the early history of Claude Code, Anthropic's agentic coding tool for the terminal: first in 0.2.21 as "Fuzzy matching for /commands" and again in 0.2.26 as "Fuzzy matching for slash commands". The second of those releases also improved code readability by showing diffs at the word level, and it gave users a new way to manage tool permissions, the /approved-tools command.